**Getting a graceful shutdown of a work item**

A graceful shutdown of a work item in a Claude API self-hosted environment needs no special option. The immediate, forced stop happens only when the request body sets `force` to `true`, and that boolean is `false` whenever it is left out. To end a unit of work gracefully, a caller can POST to the beta Stop Work endpoint, `/v1/environments/{environment_id}/work/{work_id}/stop`, with nothing but an empty JSON object, which curl writes as `-d '{}'`.